**Reading compliance review cases from Go**

Compliance review cases can be read in bulk or one at a time with anthropic-sdk-go. A GET on /v1/compliance/review/cases gives a page of cases in a `pagination.PageCursor`, while a GET on /v1/compliance/review/cases/{case_id} gives one `*anthropic.BetaComplianceReviewCase`. The bulk read is the `List` method and the single read is the `Get` method, both on the beta service `client.Beta.Compliance.Review.Cases`.

```go
client.Beta.Compliance.Review.Cases.List(ctx context.Context, params anthropic.BetaComplianceReviewCaseListParams) (*pagination.PageCursor[anthropic.BetaComplianceReviewCase], error)
client.Beta.Compliance.Review.Cases.Get(ctx context.Context, caseID string, query anthropic.BetaComplianceReviewCaseGetParams) (*anthropic.BetaComplianceReviewCase, error)
```